# Lesson: three ways a model call from a self-hosted Claude Managed Agents server gets labeled

Labels on model calls differ in how often their value changes.

**1. A fixed header.** `inference.headers` is a map of header names to values that the server attaches to every model call. It is empty by default and can be set only in the settings file. Put quotes around each fixed value: if YAML reads an unquoted value as something other than text, as it does with `true` or `0042`, the server refuses to start.

**2. A header filled from the call or session.** Writing `{ from: <source> }` in place of a fixed value supports metering by agent or person.

```yaml
inference:
  headers:
    x-team-code: "0042"
    x-call: { from: request_id }
    x-env: { from: environment_id }
    x-creator: { from: creator_subject }
```

The sources include `request_id` for the model call's ID, `session_id` for the session's ID, `environment_id` for the ID of the session's environment, and `agent_id` for the session's agent, which stays the same on a subagent's calls. Two more describe the session's creator: `creator_subject`, the single sign-on subject (`server` for the server API key), and `creator_issuer`, the identity provider's `issuer_url` (`cma` for that key). This pair serves metering at your own model gateway, never access decisions, and is omitted on calls to an inference provider's own hostname. Have the gateway drop both before it forwards a call, since a subject can be an email address.

**3. A single identifier in `metadata.user_id`.** `inference.metadata.user_id` (`CMA_INFERENCE__METADATA__USER_ID`) supplies one value for all calls, with `cma-server` sent when it is unset. It applies to `anthropic` and `foundry`, or to `gateway` with `format: anthropic-messages`. The startup log prints it. The field cannot be disabled, and all model calls fail if the provider or a proxy rejects it.